Anyone looking for Zoom's OpenAPI specs, Postman or code generation material, the beta GraphQL API, AI Companion features or an authentication reference will find them in a group of four files called Advanced. Zoom Rooms, SCIM 2.0 provisioning, rate limit details and the Quality of Service Subscription (QSS) form another group of four, called Infrastructure. The two groups are part of the reference library in the `build-zoom-rest-api-app` skill, in the partner-built Zoom plugin of the anthropics/knowledge-work-plugins repository.